**How a legal plugin reaches playbooks, email and matters**

Playbooks, templates and precedents can come from cloud storage such as Box or Egnyte. Email, calendar and documents come from an office suite such as Microsoft 365, while matter tracking and tasks use a project tracker such as Atlassian's Jira and Confluence. Team requests, notifications and triage run through chat tools such as Slack or Teams. Anthropic's Legal Productivity Plugin reaches all of these through Model Context Protocol (MCP) servers. Further integrations, among them contract lifecycle management (CLM), customer relationship management (CRM) and e-signature, appear in the complete list kept in CONNECTORS.md.